A developer on Claude Platform may need token figures at two moments. Ahead of sending a request, an estimate shows roughly how much of the model's context window the request will occupy, and the token counting API supplies that estimate. Once the response has come back, the question becomes what the request actually consumed. Each Claude API response answers this in its `usage` field.